**Q: My team keeps its processes in Process Street. Is there a way to hook that up to Claude?**

Yes. Process Street has a listing on the Claude marketplace at claude.com, where its tagline reads "Explore and update your Process Street data." The listing page, at https://claude.com/marketplace/plugins/process-street, carries an "Add to Claude" link for adding the integration. The tagline names both sides of what it covers: exploring data, such as asking about workflows, runs, tasks, users and data sets, and updating data, such as triggering new runs or completing tasks. The page also lists the individual tools that the Process Street integration provides.